**Q: When the Claude API drops one of the thinking blocks I sent back, how much of my prompt cache goes with it?**

Part of the messages cache. If the API drops a thinking block that isn't preserved on a given request, the cached prefix for that request differs starting at the block's position and continuing onward. Prompt caching matches on prefixes, so message content from there on no longer matches. The tools cache and the system cache come earlier in the `tools` → `system` → `messages` order and remain valid.

Sending thinking blocks back isn't a problem in itself. When the receiving model can read the blocks and you return them unchanged, the cache stays intact.